Claude in Chrome, the extension that lets Claude act on web pages, can run several checks on every meeting from a single calendar-prep prompt. You can ask it to label each meeting internal or external by checking the attendee domains, and to find recent email threads with those attendees about the topic. The prompt can also have it flag a missing room for in-person meetings or a missing video link for remote ones, and assign one. For external meetings, it can note attached docs or related emails to review beforehand.